Rafael maintains a Node codebase for a logistics firm and needs the exact name of the library for building Claude agents in TypeScript, along with a way to see which release he ended up with. The TypeScript Claude Agent SDK is the npm package `@anthropic-ai/claude-agent-sdk`. The `/new-sdk-app` command, in the agent-sdk-dev plugin of Anthropic's claude-plugins-official repository, installs it like this, or by specifying the latest version explicitly:

```bash
npm install @anthropic-ai/claude-agent-sdk@latest
```

After installation, the command has Claude verify the installed version. There are two ways to do so. One is to read package.json, and the other is to run:

```bash
npm list @anthropic-ai/claude-agent-sdk
```

Rafael can use either check himself. The package's npm page is https://www.npmjs.com/package/@anthropic-ai/claude-agent-sdk.